**These are routine weekly check-ins with firms we already retain. Surely I can skim the /oc-status drafts and fire them off without a real review?**

The skill's own closing note says otherwise. The `/oc-status` skill in the litigation-legal plugin (Anthropic's claude-for-legal repository) appends a send gate, a short review note, to each drafted status email for outside counsel. It reads in part: "Do not send unreviewed — even routine weekly check-ins can surface theory, strategy, or concessions the sender didn't mean to put in writing." The concern is that a harmless-looking status request can still put the company's thinking about the case on paper. Being routine is not treated as a reason to skip attorney review.